**New to this. I was about to build the "link your organization" button. Is registering an OAuth app with a client ID all the setup there is?**

A client ID alone won't do. For Linked billing (beta on the Claude API), which lets a customer approve your OAuth app so that their Claude organization pays for requests, the app needs three things configured before it can link and bill anyone:

1. **Client authentication.** Your requests to `auth.claude.com` use a client assertion, a JWT from your identity provider.
2. **An operator service account.** This is the identity that your back end uses when it sends billed Claude API requests.
3. **A default workspace.**

Finish all three, then build the linking flow and try it on a test customer, a second Claude organization of your own.